**What is the `science.md` file inside the lesson differentiation skill in anthropics/k12-teacher-skills for?**

The file `plugin/skills/k12-lesson-differentiation/references/science.md` is the science differentiation pedagogy reference in the GitHub repository anthropics/k12-teacher-skills, which holds the agent skills included with Claude for Teachers. The `k12-lesson-differentiation` skill adapts an existing lesson into tiered versions for students below, at and above proficiency level, and it loads this reference when the subject is science. The reference sets eight differentiation rules, and the skill tells Claude to apply all eight to every differentiated lesson. The first three cover output structure (R1), three-dimensional scope preservation (R2), and teaching up through the Observation → Representation → Explanation progression (R3).